**Improved SDK Developer Experience in MCP**

Improved SDK Developer Experience is the priority area of the Model Context Protocol (MCP) roadmap, updated 2026-11-16, that aims to derive more artifacts from the specification and a human-reviewed conformance test suite. Those two would act as MCP's source of truth. Today the SDKs, reference servers and quickstarts are maintained by hand. The goal is for SDKs and examples to be regenerated and revalidated as part of each release rather than repaired after it. This is the maintainers' belief and direction, not a firm commitment.